To build a skill from a demonstration in Cowork, Claude for Mac has to see the screen and track the mouse and keyboard. Seeing the screen depends on the macOS Screen recording permission, while input tracking depends on the Accessibility permission. Claude requests both at the first recording, and a restart of Claude may be requested by macOS. Preparation begins one step earlier, with installing the newest Claude for Mac version. Only Pro, Max, Ultra, and Team plans can record a skill.